**Finding a month's close files**

To locate the workbook and summary from a given month's close in Anthropic's small-business plugin, look on the Desktop first, since that is the default save location unless the user named a different path. The month appears in the filename as four-digit year, hyphen, two-digit month, which is the ISO 8601 `YYYY-MM` pattern. A workbook called `close-packet-2024-03.xlsx` and its companion `close-packet-2024-03-summary.pdf` follow this convention, which the month-end-prep skill sets for its close packet.